**Microsoft Foundry as the inference provider for self-hosted Claude Managed Agents**

Who a server connects to and who processes its model calls are separate questions, and Microsoft Foundry shows the difference. A self-hosted Claude Managed Agents server sends model calls to its inference provider, which is the Claude API unless you configure another. That default is the one case in which the server connects directly to Anthropic. Choose Microsoft Foundry and the connection goes to Microsoft Foundry instead, but Anthropic still operates the model and processes the calls.

The payload doesn't shrink with the change. Every model call, under any provider, holds the conversation so far, with its prompts, tool inputs, and tool results.

The values around that payload differ in one respect. The three `anthropic-managed-agents-*` headers, which hold session, agent, and environment IDs on Claude API calls, are never sent to Microsoft Foundry. Two markers of the server software remain. One is the `User-Agent` header, which gives the software's name and version on every model call and every request to list models. The other is the body field `metadata.user_id`, whose default value is the label `cma-server`.

Both markers let Anthropic count usage of self-hosted Managed Agents. The header serves that purpose where it reaches Anthropic, as it does on Claude API and Microsoft Foundry calls. The label serves it on any call that reaches Anthropic, even after a proxy has removed the header.

One operational consequence follows for teams that place their own proxy or gateway on the path to Microsoft Foundry. It must accept `metadata.user_id` in the request body, or every model call fails. The same rule covers the Claude API and any model gateway that accepts the Claude API's requests.